**Do parameter names follow the same rules as tool names?**

*I know a custom tool's name in Claude Managed Agents can run to 128 characters with no dots. I've been assuming the parameters inside the schema work identically, so I'm about to rename `customer.id`. Necessary?*

You can keep `customer.id`. Property names inside a custom tool's `input_schema` have a separate rule in Claude Managed Agents (beta): letters, digits, underscores, dots and hyphens are all allowed. Dots are therefore fine for properties even though they aren't for the tool's `name`.

The length limit is tighter, though. A property name must be 1 to 64 characters, against 1 to 128 for a tool name. When wrapping an MCP server's tools, look for long generated property names and shorten any that exceed 64.